To widen the range of company tools that Claude can look through, a user adds further sources in their MCP settings. This works because every searchable tool, whether email, cloud storage or ticketing, is attached as its own MCP connection. Completeness of the answers grows with the number of connections, Anthropic's documentation says. The plugin built on this arrangement is Enterprise Search, found in the knowledge-work-plugins GitHub repository.